For a lab meeting, a rotation student only has to plot gene expression. His dataset also includes surface proteins, and he doesn't want to keep that second output around.

He is working with totalVI, which jointly models the RNA and protein halves of CITE-seq data. In Anthropic's Bio-Research plugin, the scvi-tools skill's totalVI reference gets the normalized RNA alone by throwing the protein output away. A trained model's `get_normalized_expression` returns a pair, RNA first and protein second, so the second item is assigned to the underscore:

```python
rna_normalized, _ = model.get_normalized_expression(return_mean=True)
adata.layers["totalVI_normalized"] = rna_normalized
```

The normalized RNA is then stored as a layer named `totalVI_normalized` on the AnnData object, where plotting functions can read it through their `layer` argument.